**Recovering from a version mismatch in MCP**

Suppose a Model Context Protocol (MCP) client sends a request whose declared protocol version the server cannot handle. In MCP `2026-07-28`, the server's reply names the versions it accepts, which gives the client two paths. Where client and server share a version, the client can send the request again with it. Where they share none, the client can show the user an error. The reply that carries this list is the `UnsupportedProtocolVersionError`.